**Export** saves a design or slide deck from Claude Desktop for Claude for Government as a file. Open the design or deck and click **Export**; on Claude Desktop versions earlier than 19.9903.0, click its title first. A design exports as a web page (HTML) or a PDF. A deck exports as either of those or as a PowerPoint file. Exporting it yourself requires a mouse or another pointing device. Design and Slides are in beta, require version 6.6395.0 or later, and are turned on by administrators.